An office manager at a growing law firm worries that her most experienced staff member, who has totaled medical bills by hand for decades, will resist handing that work to software. A similar story appears in Anthropic's case study on EvenUp, an AI platform for personal injury firms built on Claude models. A paralegal at an Ohio personal injury firm said: "I've been doing medical billing spreadsheets for over 25 years." The paralegal described early reluctance: "At first, I was hesitant to give up control, but with the way our firm is growing, I just don't have the time I used to." Their verdict on the product was that "EvenUp has been a huge stress relief. It helps us move cases faster, benefits the client, and supports the whole firm."